**Reading the parent chain of a traced Claude request (TypeScript SDK)**

*My colleague says the Claude API span hangs directly off whatever span our checkout handler opens. Is that how it nests?*

Not quite, because there is a layer in between. A span is one timed unit of work in an OpenTelemetry trace. When you call the Anthropic TypeScript SDK from inside one of your own active spans, three levels can link together:

1. Your application's span sits at the top.
2. The SDK span is its child.
3. The Claude API span is the child of the SDK span.

So the handler's span is the grandparent of the API span. The chain depends on making the SDK call while your span is active, and that is the way API spans get connected to your application's traces.